Waiting for functionality to reach the standard API is not the only way to use it on Claude Platform. Experimental features and new model capabilities can be accessed earlier. Defining a reusable, versioned agent in Claude Managed Agents is one capability offered this way, through the value `managed-agents-2026-04-01`. A header that unlocks such pre-standard functionality is called a beta header.